On his first day with a kiosk project, Darnell adds Zoom's Windows headers and Visual Studio fills with complaints about unknown types and a class it refuses to create.

The quick reference in the Zoom plugin's Windows Meeting SDK checklist (partner-built, in `anthropics/knowledge-work-plugins`) pairs each of these compile errors with a fix:

- For a `uint32_t` error, add `#include <cstdint>` after `<windows.h>`.
- For an `AudioType` error, include `meeting_audio_interface.h` before `meeting_participants_ctrl_interface.h`.
- For a `YUVRawDataI420` error, include `zoom_sdk_raw_data_def.h`.
- For an abstract class error, implement ALL virtual methods of the interface.

The `uint32_t` fix looks like this:

```cpp
#include <windows.h>
#include <cstdint>
```

Three of the four fixes concern which headers are included and in what order. The abstract class error is solved in Darnell's own listener class instead.